**Adding and viewing external key configs in the Claude API**

When an organization needs a new external key config in the Claude API, it sends this beta request, and the resulting config belongs to the organization of whoever made the call:

```
POST /v1/organizations/external_keys
```

To see which external key configs the caller's organization has, the method changes and the path stays the same:

```
GET /v1/organizations/external_keys
```

The first operation is named Create External Key and the second List External Keys.